# How to set up a scheduled task manually in Claude Cowork

Manual setup suits someone who already knows the prompt and timing they want. Scheduled tasks are part of all paid Claude plans.

1. Open the **Scheduled tasks** page by clicking "Scheduled" in the left sidebar.
2. Click "New task" in the upper right and choose "Set up manually."
3. Fill in the **Create scheduled task** modal: a task name, the prompt describing what the task does, the approval mode, and the frequency. The frequencies are hourly, daily, weekly, on weekdays, or manually.
4. Optionally choose a model and a folder for Claude to work in.
5. Click "Save."

**Think before choosing a folder.** Scheduled tasks run remotely, using your connectors and the files saved to your Claude account, so they keep their cadence while your computer sleeps or the Claude Desktop app is closed. Picking a folder changes that. It switches on **Require this computer**, and from then on the task runs only while the computer is awake with Claude Desktop open. Only organizations with Computer access turned on are offered the **Require this computer** option.

**After saving,** the same page lists every scheduled task you have created, with upcoming and past runs viewable on any surface. From there you can run the task on demand, pause it, resume it, or delete it. Clicking into the task lets you edit its instructions, cadence, or approval mode (on the web and in Claude Desktop, if your account has modes to choose from).